Employees across a 1,100-person company began automating their daily tasks without being asked once they had Claude Enterprise, and their CTO put this down to how easy the connectors and tools were to use. The builders came from service of process, eFiling and appearance counsel operations, as well as marketing, compliance, finance and more. The company was ABC Legal, which delivers legal documents in the U.S. Its CTO, Brandon Fuller, ran the rollout earlier in 2026, as Anthropic reported in a customer story published August 17, 2026.